`thinking.display: "updates"` depends on the beta `thinking-display-updates-2026-08-18`, passed in the way each platform expects. Without it, this fragment is rejected as having an unknown `display` value:

```json
{ "thinking": { "display": "updates" } }
```

The beta runs on the Claude API, Claude Platform on AWS, Amazon Bedrock, Vertex AI and Microsoft Foundry. Its models are Claude Fable 5.2, Mythos 5.2, Fable 5.1, Mythos 5.1, Fable 5, Opus 5.6, Opus 5.5, Sonnet 5.6 and Sonnet 5.5 (with adaptive thinking).